Prompt caching in a Claude API computer use loop depends on where the `cache_control` breakpoints sit, and a request may have four. One goes after the system prompt and tool definitions. Up to three more go on the most recent turns, each on that turn's last `tool_result` block, and they move forward every turn. A batch action, where Claude makes several tool calls in one turn, deserves care: multiple breakpoints inside it act as one, though each still counts toward the limit of four.